Onboarding a new teammate to a Claude Console organization can be scripted with the Claude Admin API by supplying the person's email address and the role they should receive. The response identifies the invite with `id`, repeats the `email`, reports its `status`, and gives its expiry in `expires_at`. With an `org:admin` access token in `ANTHROPIC_AUTH_TOKEN` and no `ANTHROPIC_API_KEY` set, the Python method to call is `client.organization.invites.create`.

```python
client = anthropic.Anthropic()

invite = client.organization.invites.create(
    email="user@example.com",
    role="developer",
)
print(invite.id, invite.status, invite.expires_at)
```